`status.reason` carries the receipt for your team's response in Enterprise Frontier Safeguards (beta). It sits in the Safety Case file, the JSON in your Case bucket through which Anthropic asks you to investigate messages, and you read it once Anthropic has rewritten that file as closed. If the nested `status.reason.type` equals `responded`, Anthropic has received your response. The field can also be `null`, and that can happen even when Anthropic has the response, so only `responded` serves as confirmation from the file.